Three to five options is how many designs get evaluated when each one is modeled by hand, so the winner is only the best of a small set. That figure is the rationale given by design-space-explore, a skill in the Claude for Manufacturing plugin, for producing many variants in a single batch. The variants are created inside the engineer's already-open CAD tool, Autodesk Fusion.